The data directory of the Claude Science desktop app, which has now closed, is where the app stores a member's content on that member's own computer. It holds conversations, generated artifacts, delegation configurations, and workspace files. These sit in a subfolder for each organization, named `orgs/<organization-id>/`, and they are kept as a local database plus files.